For a seminar paper, a graduate student is comparing how technology companies describe their thinking on privacy. Her draft groups Anthropic with ordinary software vendors and reuses one generic sentence for all of them. She wonders whether Anthropic frames the subject in any particular way.

It does, and the wording is in the Anthropic Privacy Center, in its answer on GDPR (the European data protection law) and related issues. Anthropic assesses worldwide privacy laws and regulations alongside its customers' needs, and it places that assessment in what it calls the unique context of artificial intelligence and large language models.

An accurate sentence for her paper would name all three elements: the laws, the customers' needs, and the AI and large language model setting in which Anthropic weighs them. For how personal data is handled, she can read Anthropic's Privacy Policy, Data Processing Addendum and Help Center articles.